**How to form a request for an agent's versions on Amazon Bedrock**

A developer who has an agent's identifier and wants to see which versions that agent has can use List Agent Versions, an endpoint described in the Amazon Bedrock edition of Anthropic's beta API reference. The request line can be assembled in four steps.

1. Choose the HTTP method. List Agent Versions is called with `GET`.
2. Start the path with `/anthropic/v1/agents/`, the opening portion that the Amazon Bedrock reference shows for this endpoint.
3. Add the agent's identifier. The reference writes this segment as `{agent_id}`, where the braces mark a path parameter, a placeholder in the URL that the caller replaces with a real value. The value supplied determines whose versions are listed.
4. End the path with `/versions`.

Put together, with the placeholder still in position, the method and path read:

```
GET /anthropic/v1/agents/{agent_id}/versions
```

To list the versions of a second agent, the developer repeats the call with that agent's identifier in place of `{agent_id}`; the method and the fixed segments of the path stay the same. The endpoint appears under the heading "List Agent Versions" on the beta reference page titled "Versions (Amazon Bedrock)".